Some Files API files may have no contents left after you restore a self-hosted Claude Managed Agents database from a backup. A list of those files is available, and producing it belongs to the checks that return the deployment to service, provided that the restored deployment uses the Files API. The documentation shipped in the archive of the new release shows how to run the command that produces the list, `cma-server files audit`.